Adding metadata by hand to every chunk of a long report, so that each chunk's embedding reflects the report as a whole, is work that one Voyage AI model family makes unnecessary. Its chunk-level vectors capture full document context on their own, at 256, 512, 1024 (the default), or 2048 dimensions. These are the contextualized chunk embedding models, called with `contextualized_embed()` in place of `embed()`. The newer one, tuned for general-purpose and multilingual retrieval quality, is `voyage-context-4`; the previous generation is `voyage-context-3`.